**Our customer-owned storage bucket for the Claude API is back to healthy. Can I close the incident?**

One step remains: let your Anthropic account team know that the bucket is working again. When `status.healthy` in the response from `GET /v1/organizations/external_storage/{external_storage_id}` (Admin API, header `anthropic-beta: efs-2026-10-01`) reads `true` following a failure, you know the bucket passed the latest daily check that reached a result. That leaves open what happened to data during the failure. Once you report the recovery, the account team can confirm whether Anthropic has to recover data from the period when the bucket was failing.